`tfcompattest` is part of `tfcompat`, the breaking-change tool in Anthropic's anthropics/terraform-provider-anthropic repository. It can run the same test cases that tfcompat uses against any plugin-framework provider, from that provider's own Go tests. Setup has two parts: add a `require` and a `replace` for the tfcompat module, then follow the example in `tfcompattest/kit.go`.